`traceability_complete` and `qty_suspect_is_minimum` are two flags that govern how `root-cause-capa` handles the scope of suspect parts on a nonconformance report (NCR). The rules come from the NCR contract of the claude-for-manufacturing plugin in anthropics/claude-plugins-official. When `traceability_complete` is false, the skill carries the widened scope forward with its reasoning and never re-narrows it. When `qty_suspect_is_minimum` is true, it prints the scope as "at least N" everywhere the scope appears, the 8D and the customer pack included.